**Side-by-side comparison: the two hosting options of Claude in Microsoft Foundry**

A Claude deployment in Microsoft Foundry is either Hosted on Azure or Hosted on Anthropic. The table shows where the choice matters and where it changes nothing.

| Item | Hosted on Azure | Hosted on Anthropic |
| --- | --- | --- |
| Models | Eight | All Claude models on Foundry |
| Web search | `web_search_20250305` only | Later versions too |
| Web fetch | `web_fetch_20250910` only | Later versions too |
| Message Batches API, Models API | No | No |
| Admin API, Compliance API | No | No |
| Claude Managed Agents, Advisor tool | No | No |
| Signing in with Claude | No | No |
| `/v1/user_profiles` | No | No |

The eight Azure-hosted models are Claude Opus 5.5, Opus 5, and Opus 4.8; Claude Sonnet 5.6, Sonnet 5.5, and Sonnet 5; and Claude Haiku 5.5 and Haiku 4.5. Each of them can also be hosted on Anthropic.

The web tool rows have a practical consequence. With only the basic versions supported, an Azure-hosted deployment offers no dynamic filtering, response inclusion, or cache bypass.

Rows with two "No" entries describe Foundry as a whole. For the last two of them, the work moves to the first-party Claude API: a Signing in with Claude app is created in an organization there, and user profiles are created there too.

The table is not a full feature list, and Foundry supports most Claude features. The **Availability** section on a feature's page states whether Foundry supports it and under which hosting option.